**Worked example: reading a payroll-prep totals block**

The payroll-prep skill in Anthropic's Small Business plugin produces a run sheet that an owner reviews before approving payroll. Its totals block follows this sample:

```
Pay period      Mar 2 – Mar 15
Pay date        Mar 20

People                    5
Regular hours         182.0
Overtime hours         32.0
PTO hours              16.0

Gross wages       $ 9,840.00
Employer taxes    $   812.00
Total cash        USD 10,652.00

Prior period      $ 8,960.00   (+9.8%)
Open flags                 2
```

The top lines fix the pay period and pay date. Below them come the headcount and the regular, overtime and PTO hours, followed by gross wages, employer taxes and total cash.

The $812.00 tax line appears only because a payroll provider supplied it. The skill's instruction to Claude is "Never estimate the tax figure," since an owner who plans cash around an estimate is misled by a number that looks precise. The skill says Gusto and QuickBooks Payroll both supply the figure, and the sheet should name whichever one it came from. With no provider connected, the line would read "not available — no payroll provider connected" and the total would be labeled gross wages only.

The prior-period line shows the earlier amount and the percentage change. Any move over 10% gets a variance line, which is one sentence naming the driver of the change. If the data does not reveal the driver, Claude is told to say that rather than offer a theory.

Two open flags, meaning unresolved problems noted on people's lines, close the block. Flags still open at approval are ones the owner chose to leave. The skill has Claude repeat the count in the final approval question anyway, as the owner's last chance to change their mind before the sheet becomes a paycheck.